`Voice mode needs a Claude.ai account` appears in Claude Code when it can't find a usable claude.ai sign-in at the moment you run `/voice` (the command that enables voice dictation) or start recording. Signing in again with `/login` fixes it. A different message, `Voice mode is disabled by your organization's policy`, means that an administrator policy for your organization turns voice dictation off. In that case, ask your organization administrator to confirm whether dictation is available to your organization.